A shell script at a construction company exports its Claude Tag Bundles to a spreadsheet with cURL. The export always ends after the first batch, and the author's attempt to ask for page 2 by number went nowhere.

Lists in the Claude Tag API, the beta that lets Claude Enterprise organizations manage Claude Tag in Slack, are paged with a cursor, an opaque value marking where to continue. While more pages remain, the JSON response holds it in `next_page`. The script copies that value exactly as received into the `page` parameter of the following request, then does the same with the next response.

The loop ends when a response contains `"next_page": null`, meaning there is no cursor. The script must never parse a cursor, edit one, or build its own, so a page counter cannot stand in for it.